**Telling the server to stop resending one event**

Oliver's agent reacts to chat messages, and a message that has gone stale is useless to it. His endpoint refused such deliveries with an error status, and the MCP server simply sent them again. He considered unsubscribing, but he still wants new messages.

Webhook delivery in the Model Context Protocol Events Extension (SEP-3415, created 2026-10-05, status Final) has a status for this case. A receiver that intentionally rejects a delivery and does not want it retried, for example because the event is stale or already processed, responds:

```
410 Gone
```

The server MUST treat `410` as a non-retryable failure for that single delivery, the same way it treats `413`. The subscription itself is unaffected, so later events keep arriving at Oliver's callback URL. Other non-`2xx` responses lead to retries with exponential backoff.